**Where PHP code can drop `type` and where it must keep it**

An array request in PHP still has to carry its `'type'` after the move to Claude API version `2026-10-21`, since array-style requests are unchanged. Method calls are where the edits happen. Adding a resource to a beta session uses `'file'` when no type is given, so the argument is optional. Wherever you do pass a one-value type, supply the string, as the old enum case is gone. The two places that take only the string are `withType()` and the `type` argument of `$client->beta->sessions->resources->add()`.